A customer arranging an exchange, another reporting a performance problem and a third asking about a bill would each land in a different class: order-related, technical issue and account management respectively. Software bugs also sit under technical issue, password resets under account management, and returns under order-related. These placements come from the sample two-level scheme Anthropic offers for Claude ticket routing, where twelve user intent categories each hold three or four subcategories.